**Q: I tried Claude Fable 5 on a few small scripts and some summaries. It did fine, but I didn't see what the fuss is about. Am I testing it wrong?**

Your test set is probably too easy to show its range. Claude Fable 5 handles straightforward tasks reliably, but evaluating it only on simple workloads tends to undersell what it can do. The model takes on problems that were too complex, too long-running, or too ambiguous for earlier models, and it is especially effective at end-to-end work that would occupy a person for hours, days, or weeks. Teams that report the best outcomes point Claude Fable 5 at their hardest unsolved problems, so build your evaluation from those.